A skill in Claude Code can hold an artifact prompt that gets reused, so that the prompt is invoked as a command. An artifact is a live, interactive page that Claude Code publishes to claude.ai on Pro, Max, Ultra, Team, and Enterprise plans. A prompt like this one, used on many pull requests, is a candidate:

```text
Make an artifact that walks through this PR with the diff annotated inline.
```